Under pytest, the alias from `httpx` to its fork `httpx2` has to run before `respx`, `pytest-httpx` or any test module loads; otherwise those mocks miss requests from the `anthropic` Python SDK 1.x. An early plugin achieves that order. Configure it in `pyproject.toml` (or the `pytest.ini`, `setup.cfg` or `tox.ini` equivalent), adding to any current `addopts` without overwriting it:

```toml
[tool.pytest.ini_options]
addopts = "-p tests._alias_httpx"
pythonpath = ["."]
```

The plugin itself is the file `tests/_alias_httpx.py`:

```python
import httpx2

httpx2.alias_httpx()
```